A developer who wants schema-conforming JSON from a Fable or Mythos model on Claude Platform can pick `claude-fable-5-2`, `claude-mythos-5-2`, `claude-fable-5-1`, `claude-mythos-5-1`, `claude-fable-5`, `claude-mythos-5` or `claude-mythos-preview`. Each of these models supports sending a JSON schema with the request and getting a response that follows it, the feature known as structured outputs.